**`claude --bg` and workspace trust (Claude Code v2.1.281)**

`claude --bg` starts a Claude Code background session, the kind listed in agent view (research preview). In v2.1.281 it began checking workspace trust for the session's directory first, and so did the commands that restart a session. The outcome depends on where you run the command. From a terminal in that directory, the trust dialog appears if you haven't accepted it yet. Where no dialog can appear, such as in a script, the command exits with a `Workspace not trusted` error.